**Compaction support across two Python SDK releases**

Compaction features reached the Anthropic Python SDK in two steps during September 2026. The API part came first: on 2026-09-15, version 1.6.0 introduced signed compaction blocks and a compaction parameter, marked beta. The tools part came next: on 2026-09-18, version 1.7.0 gave the tool runner a method named `compact_before_next_turn()`.